**Footnote links in a chat UI built on Managed Agents**

*Our designer wants clickable source footnotes under each reply. I planned to read citation data from the `agent.message` events, since all our `search_result` blocks have `citations.enabled` set to `true`. Will that plan hold up?*

It won't. In Claude Managed Agents, `agent.message` events don't include citations for search results, and enabling citations on every `search_result` block doesn't change that. You still have to set the flag, because each block sent in a Managed Agents tool result must include `citations`, with `enabled` set to `true`. The events simply give your UI no citation references to render. On the Messages API, by contrast, Claude attaches citation references to the text blocks that draw on a search result when `citations.enabled` is `true`.